**Q: Before adopting `runner-scaffold.mjs` from the Claude API skill, I want to know how much plumbing is left for me. Retries, hung cases, picking up an interrupted run: are those my problem?**

They are already handled. The eval runner scaffold comes with these properties:

- rep-aware filenames (a rep is one repetition of a case) with resume
- frozen-pairwise-reference handling
- a read-only `_state.json`
- jittered backoff
- a per-case wall-clock ceiling
- a served-model assertion
- a harness-integrity gate
- a failure sidecar file

Your work is the app-specific part, which means filling in `loadCases`, `runCase` and `gradeCase`. The gate has one visible effect at the start: the first run exits with code 2 until the human user runs the scaffold once with `--approve-harness`.